**Does a nonexistent branch make marketplace validation return an HTTP error?**

*My CI job assumes a mistyped branch name throws a 400 from `validate_repository`. Safe assumption?*

No. The Claude Enterprise Plugins API's `validate_repository` endpoint, which checks plugin marketplace content in a public GitHub repository, returns `400` only for a `ref` that is malformed: empty, over 255 characters, containing `..`, or using anything besides ASCII letters, digits, `.`, `_`, `-`, `+` and `/`.

A typo that still looks like a valid branch name passes those checks. The request succeeds, the report has `valid: false`, and `manifest_error` says the branch was not found. Have CI read the report, as in this Python SDK example:

```python
client = anthropic.Anthropic()

report = client.organization.plugin_marketplaces.validate_repository(
    repository_url="https://github.com/example-org/claude-plugins",
    ref="release-candidate",
)
if not report.valid:
    print(report.manifest_error)
```